After a reorganization, a marine-parts wholesaler has six Claude workspaces, and its quoting tool and order-status bot are the only ones meant to use the company's AWS KMS key. The current safeguard is a pinned chat message asking the other teams to leave the key alone.

Claude Platform offers something enforceable. When an organization brings its own AWS KMS key (CMEK), the key policy from setup lets every workspace in the Anthropic organization use that key. An optional condition in the policy names the permitted workspaces, and a workspace that isn't listed can't use the key.

The developer replaces the `AllowAnthropicCMEKCrypto` statement with the version that lists compartment IDs, the identifiers that stand for workspaces in the policy, under `kms:EncryptionContext:anthropic:compartment_uuid`. Each ID goes in before the key is attached to that workspace. A key that already protects data needs one more statement.